"Should every tool answer early and report back later?" asks the developer of a warehouse management agent. The agent has three custom tools: a shelf lookup that returns in two seconds, a stock adjustment that returns in five, and a route optimization job on another system that takes eight minutes.

Only the third suits async tools on the Claude Messages API. With that feature, the application answers a call at once with a `tool_result` whose `status` is `"running"` and sends a second `tool_result` for the same call when the work is done. It is meant for custom tools that take minutes, such as a test run, a build, or a job on another system.

The shelf lookup and the stock adjustment should keep ordinary results. For a tool that returns in seconds, an ordinary result is simpler, because sending the result later usually costs another request and a response.